A cloud administrator is asked for a Google Cloud service account key so that Claude Code sessions behind the self-hosted Agent Proxy (public beta) can work with BigQuery. He plans to grant BigQuery Data Viewer and assumes that a read-only role keeps data in place.

Read-only roles such as BigQuery Data Viewer still allow exports, and path limits don't check the request body that names tables and buckets. He limits the account in Google Cloud:

- **Reads and writes**: grant access per dataset and per bucket, with write access only where sessions must write.
- **Exports and writes outside his projects**: use VPC Service Controls to limit where data can go.
- **Jobs and queries**: if sessions don't need them, don't grant BigQuery Job User or another role that can create jobs.